**Other tools use the same names as Managed Agents files**

Naming conventions collide in repositories that several tools share. A conda project keeps `environment.yml`, Kubernetes uses `deployments/` folders, and Claude Code plugins use similar names too. None of these were written as Claude Managed Agents resources, yet a recursive search that relies on names and locations can treat them as such. That search happens whenever `ant apply`, the sync command of the Anthropic CLI (2.18.0 or later), is given `.` or a directory, so read its `--dry-run` plan before approving one.